**Offboarding a developer from a Claude apps gateway**

Offboarding one developer from a Claude apps gateway is done in the identity provider (IdP) that the gateway uses for sign-in. Disable the developer there and revoke their refresh token. If the IdP refuses their next refresh, their session ends within the `ttl_hours` lifetime, the gateway's session duration, so an existing session can keep working for up to that long.